Hana is a graduate student with little spare time. She hesitates over when to bring an AI assistant into her research, and she is unsure how to judge or share work that it helped produce. Before starting any course, she wants to know what she will walk away with.

Claude Academy's course "AI Fluency: Framework & Foundations" states four outcomes. By the end, learners should have:

- a framework for thoughtful interaction with AI
- confidence in choosing when and how to work with AI effectively
- practical skills for collaborating with AI
- the ability to evaluate and disseminate AI-assisted work responsibly

The second and fourth outcomes match Hana's two concerns directly. She would build toward them by practicing with a language model of her choice throughout the course, at no subscription cost.